A freelance developer is building a panel that shows who may help edit a client's event on Zoom Events and lets the client add or drop those helpers. He typed the read permission, copied it, swapped the last word for the write version, and now cannot find that name in the list.

The cause is one letter. In the classic OAuth scopes reference of the partner-built Zoom plugin (anthropics/knowledge-work-plugins), the co-editor scopes are spelled differently for reading and writing:

```
zoom_events_coeditor:write
zoom_events_coeditor:write:admin
zoom_events_coeditors:read
zoom_events_coeditors:read:admin
```

The write scope is singular, and its API is Add or remove event co-editors. The read scope is plural, and its API is List coeditors. Each has an `:admin` variant with the same spelling and the same API. His panel needs `zoom_events_coeditors:read` for the list and `zoom_events_coeditor:write` for the changes.